Individual columns are the unit of retrieval in the Claude Cookbook's Text to SQL guide (September 23, 2024), so a search for the schema relevant to a question returns entries such as the `salary` column of `employees`. Every column is described by a line giving its table, name and type, with the same three values stored as metadata. In the Python notebook, these items are embedded with VoyageAI's `voyage-2` model by calling `vectordb.load_data(schema_data)`, where `vectordb` is an instance of the guide's `VectorDB` class.

```python
{
    "text": f"Table: {table[0]}, Column: {col[1]}, Type: {col[2]}",
    "metadata": {"table": table[0], "column": col[1], "type": col[2]},
}
```